**How many files `/resume` reads on an SSH host**

`/resume` on Amazon Bedrock lists Claude Code sessions saved on a Linux or macOS SSH host. Claude Desktop first runs `claude auth status` on the host, which opens no session. Version 7.37095.0 or later then skips the sessions that it already has for this host and checks up to 60 of the folder's other session files, newest first. Names, sizes, and times reach the device for up to the folder's 200 newest session files (more if the folder's path on the host exceeds 200 characters), and up to 20 for each worktree of the folder.